A travel-booking agent built on Claude Fable 5.1 works for several turns, then every further request in that conversation returns a 400 error. Just before the failures began, the application had trimmed some old flight-search results from the history to make the request smaller.

This is the default outcome of the preserved-thinking check on the Claude API. Each `thinking` block carries a `signature` that records the system prompt, tools and messages preceding it. The API recomputes that record from the request. When a replayed block no longer matches and the API enforces the check, the request fails with a 400 error. The same stale block fails again on each later request that replays it, which explains the repeated errors. Trimming old tool results to save cost has no workaround, so the developer removes that step and leaves earlier turns exactly as they were first sent.